**Q: I'm reading through the claude-agent-sdk-python repo for the first time and keep seeing `build-and-publish.yml` come up. What does that workflow actually handle?**

It carries out a release of the Claude Agent SDK for Python from build to tag. `build-and-publish.yml` is a reusable workflow, called by both the automatic and the manual release flows, and it does the following:

1. Builds platform-specific wheels on 5 OS targets.
2. Publishes to PyPI.
3. Updates the version files.
4. Generates a changelog entry using Claude.
5. Pushes to `main`.
6. Creates a git tag and a GitHub Release.

So the changelog entry, the version file updates and the tag all come from the same workflow that uploads the `claude-agent-sdk` package.